**Q: New to this. What are the moving parts of setting up an MCP tunnel on Claude Platform? I can't tell what happens in the browser and what happens on my infrastructure.**

Think of an MCP tunnels deployment (research preview) as two halves.

The Claude Console half covers four jobs: creating the tunnel, registering your CA certificate, retrieving the tunnel token, and attaching the upstream MCP servers, meaning the servers in your private network that the tunnel routes to, to an agent.

The other half is the tunnel stack, the software that runs inside your network and dials in using the tunnel token. You deploy it with either Helm or Docker Compose, and each has its own deploy guide. If you set up programmatic access through Workload Identity Federation, the stack fetches the token and registers the CA certificate automatically.